**Header for the MCP tunnel certificate API (Claude Enterprise, beta)**

*I want my own script to call the API that the tunnel's setup component uses for its CA. I have a setup token. Anything else I must send?*

Yes, a beta header. The setup component of the tunnel stack adds its certificate authority (CA) through Anthropic's tunnel certificate API, and that API is in beta. Any code of yours that calls it with a setup token has to include this header:

```
anthropic-beta: mcp-tunnels-2026-06-22
```

The header is required. The setup token is the credential for adding, viewing, and revoking a tunnel's CAs. An Owner or Primary Owner creates it in claude.ai for one tunnel, with a lifetime of 1 or 7 days.